**Storing a secret and using a secret: two separate mechanisms**

A self-hosted Claude Managed Agents server handles credentials with two mechanisms that solve different problems. One decides where a secret rests. The other decides whether a sandbox ever sees it.

*At rest.* The secrets of vault credentials go into the server's database by default. A `secret_store` section in the settings file sends each new one to AWS Secrets Manager, Google Cloud Secret Manager, Azure Key Vault, or HashiCorp Vault, under a reserved name prefix. The values in that section work as the server's route back to what it wrote, so they are chosen once. Earlier secrets can no longer be found after `secret_store` is removed, after `address` is aimed at a different Vault, or after a change to `type`, `prefix`, `region`, `project`, `vault_url`, `mount`, or `namespace` (the last two are optional and belong to HashiCorp Vault). Putting the old values back is the only way to find them again.

The prefix is also the unit of access. The server has one identity, and that identity can read everything under the prefix. Two groups that must not reach each other's credentials therefore need two deployments, and each deployment needs an identity of its own plus a prefix or key vault of its own.

*In use.* An environment variable credential lets the commands an agent runs call a service without the secret entering the sandbox. The sandbox holds a placeholder, and the egress gateway writes the real value into requests bound for the hosts that the credential lists.

That gateway is `cma-egress`, a proxy included in the release archive that sits between the sandboxes and the internet. It is off by default. A server whose gateway is off accepts no environment variable credentials.